While upgrading a podcast transcript summarizer from Claude Sonnet 4 to Claude Sonnet 5.6, a developer finds a shared config that attaches four opt-in headers to every call. Nobody remembers which ones still matter.

Claude Sonnet 5.6 doesn't need these beta headers. When migrating from Claude Sonnet 4.5, Claude Sonnet 4, or Claude Haiku 4.5, remove:

- `context-1m-2025-08-07`
- `interleaved-thinking-2025-05-14`, because adaptive thinking on Claude Sonnet 5.6 runs between tool calls automatically

When the starting model is Claude Sonnet 4, as it is for this summarizer, also remove:

- `output-128k-2025-02-19`
- `token-efficient-tools-2025-02-19`

A fifth header, `fine-grained-tool-streaming-2025-05-14`, is handled differently for these starting models. If your code sends it, replace it with `eager_input_streaming: true` on each user-defined tool that needs it.